**I do a fair amount of fundamental research before I look at a chart. Which tools in the Webull plugin for Claude cover what analysts think and background on a company?**

Three tools in the Webull plugin fit that kind of work. Two concern analysts: `get_analyst_rating` and `get_analyst_target_price`. They match the analyst ratings and price targets that Webull's Claude marketplace listing names among the topics you can ask about in chat. The third, `get_company_profile`, is the company tool, and its name indicates a profile of a company. Note that the price target tool is spelled `get_analyst_target_price`, with "target" before "price", although the listing's prose says "price targets".